**Command auto-discovery in Claude Code plugins**

Auto-discovery is the mechanism by which Claude Code finds the slash commands bundled in a plugin. As described in the plugin-features reference of the command-development skill (plugin-dev plugin, anthropics/claude-plugins-official repository), Claude Code looks for Markdown files in the plugin's `commands/` directory, which sits next to the `plugin.json` manifest. The commands are discovered when the plugin loads, and the author does not register them manually.

```
plugin-name/
├── commands/              # Auto-discovered commands
│   ├── foo.md
│   └── bar.md
└── plugin.json           # Plugin manifest
```